**Q: I'm new to extended thinking, and one of my responses contains an entry that says `thinking_dropped`. Did Claude's answer lose something?**

The entry describes your input, not the answer. In the beta Messages API (`POST /v1/messages`), the `input_transformations` array reports changes made to a request before the model sees it. A `thinking_dropped` entry means that one block from the `messages` you sent failed a binding check and was removed from the prompt, so the model never saw it.

The removed block can be a `thinking`, `redacted_thinking` or `connector_text` block. The entry's `path` tells you where the block was in your request, and its `reason` names the check that removed it. These entries are reported only when you send `anthropic-beta: thinking-binding-controls-2026-08-01`.